Draup for Sales reports an account's strategic priorities, which Draup's Claude marketplace listing describes as board-level priorities. Each priority is given together with the incumbents tied to it, meaning the vendors already in place, and the technology tied to it. An account here is a company that a business-to-business seller is researching, and the answers rest on Draup's proprietary data.